**Years of beta APIs taught me to send every relevant beta value at once, just to be safe. Memory stores are part of Claude Managed Agents, so I should send the Managed Agents value plus the memory one, right?**

That habit fails here. A memory store request that carries both `managed-agents-2026-04-01` and `agent-memory-2026-07-22` is rejected with a 400 error. The memory value replaces the Managed Agents value on these endpoints:

```
anthropic-beta: agent-memory-2026-07-22
```

Keep `managed-agents-2026-04-01` for agents, environments, sessions, vaults, deployments and deployment runs. With the SDK, there is nothing to choose by hand: calls under `client.beta.memory_stores.*` get `agent-memory-2026-07-22` automatically. The request still needs its `anthropic-version` header and API key.